"Common Drift and Breaks", the Zoom plugin's Contact Center troubleshooting guide, sets out three checks for behavior that changes after a release. It says to confirm the SDK version running in production, then to review the changelog and deprecation notes, and finally to add adapter guards for optional fields and methods. The Zoom plugin is a partner-built Claude plugin in the GitHub repository anthropics/knowledge-work-plugins.